**VPC Service Controls perimeters and EFS service accounts**

A VPC Service Controls perimeter has to allow the service accounts used by Enterprise Frontier Safeguards (EFS, beta) on Claude Models on Google Cloud (Google managed). Their names appear in `cms-setup/accounts.tf` in the Terraform module, in the commands that link a project, and in the commands that give access to the key. Because VPC Service Controls can block setup, as can domain-restricted sharing, a platform using either one speaks with its Anthropic account team first. Its Google Cloud account team can also help.